**Skills over MCP in Claude: what an MCP server can deliver**

An MCP server that is connected to Claude offers tools for Claude to use. The feature called Skills over MCP lets the same server supply a second kind of thing, skills. In the words of the Claude changelog, skills are "the instructions for doing a task well." A server that delivers skills hands them to Claude alongside its tools, so one connection can bring both the tools and the guidance on carrying out a task.

The feature began as a beta. A Claude changelog entry titled "Skills from MCP servers are now generally available" announced the end of that stage with the sentence "Skills over MCP is out of beta." The two names, "skills from MCP servers" and "Skills over MCP," refer to the same feature.

General availability came with a default setting that depends on the plan. For people on the Pro, Max, and Ultra plans, the feature is on by default, and there is no switch to set. A Pro subscriber who connects an MCP server that delivers skills therefore has no toggle to find before that server can give its skills to Claude. The same holds for a Max or Ultra subscriber. The announcement says that a connected server can give Claude skills, which describes an ability the server has and does not mean that every server provides them.